Two arrangements both described as "zero data retention" show up in the planning notes for a chess-coaching app, and the developer wants to merge them into one line. One is the older arrangement that the team already has, and the other is Enterprise Frontier Safeguards (EFS, in beta).

They differ in how safety works. The older one is Legacy ZDR: Zero Data Retention with real-time safeguards but without automated safety monitoring, the systems that look for patterns of misuse across many requests. Under Legacy ZDR, Anthropic doesn't store prompts or responses after the API response is returned, except where needed to comply with law or combat misuse. The notes should keep that exception.

EFS is ZDR for eligible organizations that use Claude's most capable models. It includes automated safety monitoring, which analyzes data stored in the customer's cloud account, and the customer's team reviews any findings. The developer keeps two lines.